**Children of the `anthropic.environment.work` span**

`anthropic.environment.work` is the OpenTelemetry span for one work item in a self-hosted sandbox, emitted by the CLI and by the Anthropic SDK in Python, TypeScript, and Go. It has two kinds of children. The first kind is the span for each request that the environment worker, an SDK helper that claims work items, sends while handling the item. The second kind is the tool span for each tool the worker runs for that item.